**pyright reports on beta Claude messages in Python**

After moving to version 2 of the Anthropic Python SDK, pyright flags `message["content"]` when `message` is a `BetaMessageParam`. The message might be a system message, and `content` is optional in that role's type, `BetaSystemMessageParam`. Ruling out `"system"` through `message["role"]` avoids the report, as does:

```python
message.get("content")
```

The same beta type owns `clear_at` and `output_config`, which is why user and assistant messages carrying those keys don't type-check. Neither point changes runtime behavior.